**Q: We upgraded from Opus 4.5 to Opus 4.6 and kept our thinking settings. Anything to fix?**

*Our Messages API requests on the Claude API still carry `thinking={"type": "enabled", "budget_tokens": 10000}`.*

Plan a migration. That setting is extended thinking, and on the Claude API's Messages API it is deprecated for Claude Opus 4.6, as it is for Claude Sonnet 4.6. Your previous model, Claude Opus 4.5, has it listed as available, so the upgrade changed its status.

Both 4.6 models remain among the models that support the setting, and keeping budget-setting code until you can migrate is a valid use. The next step up breaks it: Claude 4.7 and later reject such requests with a 400 error. To migrate, remove `budget_tokens`, set the thinking type to `"adaptive"`, and pick an effort level.